**Identity profiles for @Claude: definition and contents**

@Claude is the agent that responds when someone tags `@Claude` in a connected chat surface, and it is backed by remote Claude Code sessions. Part of its configuration is held in identity profiles. The `config-guide` skill of the claude-tag-troubleshoot plugin, published in the GitHub repository anthropics/claude-tag-plugins, defines an identity profile as a named, reusable bundle of policy. The purpose of a profile is reuse: one policy bundle is defined once and then used across many places.

A profile can hold five kinds of content:

1. **Network rules**, which are ordered allow/deny entries for outbound traffic.
2. **Credentials**, meaning secrets such as API keys and OAuth tokens that are made available to the session's tools.
3. **GitHub repository permissions**, which give read access, and optionally write access, to specific repositories.
4. **Plugins.**
5. **An instructions addendum.**

The last two items shape what a session loads and what it is told. A plugin attached to a profile loads in every session that the profile applies to, so the reach of the plugin follows the reach of the profile. The instructions addendum is free text, and it is optional. When a profile has one, the text is appended to the system prompt.

Profiles are managed on claude.ai. The path runs from admin settings to **Claude in Slack** and then to **Profiles**.